**I assumed feature requests for the MCP spec go in GitHub Discussions, like most open-source projects, but I can't start a thread. What am I missing?**

Write access. In the modelcontextprotocol/modelcontextprotocol repository, only people with write access to that repository can open a discussion. GitHub Discussions there hold meeting agendas and notes, which sit in the Meeting Notes categories, and announcements.

Your feature request has a different starting point. For the Model Context Protocol (MCP) project, ideas, feature requests and questions start on the MCP Contributor Discord at discord.gg/modelcontextprotocol. Raise it there, keeping in mind that responses on the server are best-effort.